# Per-model thinking settings in a Python routing layer

An application that sends Claude Messages API requests to several models cannot use one thinking configuration for all of them. Two modes exist. Extended thinking sets `thinking.type` to `"enabled"` and fixes the depth with `budget_tokens`. Adaptive thinking sets the type to `"adaptive"` and controls depth with `output_config.effort`.

| Model | What `"enabled"` does | Action |
| --- | --- | --- |
| Claude Haiku 4.5 | Only thinking mode available | Keep `budget_tokens` |
| Claude Opus 4.5 (deprecated) | Only thinking mode available | Keep `budget_tokens` |
| Claude Opus 4.6, Claude Sonnet 4.6 | Accepted, but deprecated | Migrate |
| Claude 4.7 and later, such as Claude Opus 5.6 | 400 error | Migrate |

The first two rows change only when that traffic switches to a model with adaptive thinking.

For the Claude Sonnet 4.6 route, the Python SDK argument `thinking={"type": "enabled", "budget_tokens": 10000}` gives way to two arguments:

```python
client = anthropic.Anthropic()
prompt = "Summarize the trade-offs of this shipping plan."

response = client.messages.create(
    model="claude-sonnet-4-6",
    max_tokens=16000,
    thinking={"type": "adaptive"},
    output_config={"effort": "high"},
    messages=[{"role": "user", "content": prompt}],
)
```

The `effort` key belongs in `output_config`, not inside `thinking`.

To learn what would break before touching the router, prompt the `/claude-api` command to check what moving off extended thinking changes in the project, and end the prompt with "Don't edit code." A separate `/claude-api` prompt can ask it to migrate the project from extended thinking to adaptive thinking.